**My understanding is that the built-in browser in Claude Desktop on third-party (3P) only lets Claude read web pages. Is that right?**

No, reading is one of four things it supports. According to Anthropic's Claude changelog entry of Sep 17, 2026, people using the built-in browser can direct Claude to read pages, click, type, and fill in forms on the sites they work in. A person could, for instance, have Claude read a page on a work site and then fill in a form there. The browser is for Cowork and Code sessions in Claude Desktop on third-party (3P), the version of the app that sends model inference through a provider your organization configures, and an admin has to turn it on first.